**Designing our token table for Claude linked billing. When a customer links a second time, should I keep the existing row's access token or overwrite it?**

Overwrite it. In linked billing (part of the Claude Platform OAuth beta), a customer's access token is tied to the connection that issued it, which is the record joining their Claude organization to your user profile. It works for that connection only.

Once that connection has ended, requests carrying its token can fail with either 401 `authentication_error` or 403 `user_profile_billing_not_authorized`, and the customer linking again doesn't revive the old token. After a relink, send requests with the access token from the new connection.